**Worked example: a Chicago housing matter in the legal-clinic plugin**

Suppose a student in a law school clinic is handling a tenant's case in Chicago and uses the `/legal-clinic:deadlines` skill from Claude for Law School Clinics, the plugin in Anthropic's claude-for-legal repository. The supervisor has not yet completed the Illinois plausibility-bands file, which is meant to hold typical ranges for checking whether a deadline looks reasonable.

**The skill's response.** The student enters an eviction response date. If the skill accepts it, the entry carries `warnings: no-plausibility-band`, because with the Illinois file unfilled the plausibility check is effectively off.

**The hints on file.** Four housing rows exist, each an unconfirmed suggestion for the supervisor to verify:

- The forcible entry and detainer (eviction) response is short, "often days not weeks," with 735 ILCS 5/9-106.1 and local rule cited.
- The nonpayment-of-rent notice under 735 ILCS 5/9-209 is hinted as a 5-day notice, a cure period to confirm against the statute.
- The breach-of-lease notice under 735 ILCS 5/9-210 is hinted as a 10-day notice.
- Security-deposit return is hinted at 45 days after termination under Chicago RLTO § 5-12-080, which is city-specific.

**Counting the date.** The file states that computation-of-time rules govern every entry. For an Illinois court it directs the student to 735 ILCS 5/1-109, to Supreme Court Rule 12 on service-method extensions, and to the local rules of the circuit court handling the case. In federal court the corresponding references are FRCP 6(a) and 6(d).

**The local check.** Local rules are always to be confirmed. If the case is in the Circuit Court of Cook County, the student also checks that court's own General Orders and local rules, which stand apart from the statewide Supreme Court Rules.